A fast way to test a Zoom Rivet app is to confirm that each active module can finish one API call and one event callback. Alongside that, the client should start and bind to its expected ports, and webhook verification should succeed for the events the app subscribes to. Where User OAuth applies, its install/callback flow should work end-to-end. These four tests for `@zoom/rivet` are the quick probes of the Rivet SDK 5-Minute Preflight Runbook in the partner-built Zoom plugin of Anthropic's `anthropics/knowledge-work-plugins` repository.